# How to Install the Slack Plugin in Claude Code

These steps connect the Claude Code CLI to a Slack workspace using the Slack plugin, which relies on the Slack MCP server, the service Slack hosts to handle search, messaging, canvases and user profiles.

**1. Check the prerequisites.** The Claude Code CLI must be installed (Cursor IDE is the other tool the plugin supports). You also need access to a Slack workspace where the administrator has approved MCP integration. Without that approval the feature cannot be used.

**2. Clone the plugin and load it.** Copy the repository locally, move into it and start Claude Code with the folder as the plugin directory:

```bash
git clone https://github.com/slackapi/slack-mcp-plugin.git
cd slack-mcp-plugin
claude --plugin-dir ./
```

**3. Authenticate.** Loading the plugin configures the Slack MCP server automatically. Claude Code then prompts you to authenticate into your Slack workspace via OAuth.

**What the plugin configures.** The settings it uses are in the file `.mcp.json`:

```json
{
  "mcpServers": {
    "slack": {
      "type": "http",
      "url": "https://mcp.slack.com/mcp",
      "oauth": {
        "clientId": "1601185624273.8899143856786",
        "callbackPort": 3118
      }
    }
  }
}
```

Under `mcpServers` the file defines one server, named `slack`. Its `type` is `http` and its `url` is `https://mcp.slack.com/mcp`. The `oauth` block holds two values, the `clientId` `1601185624273.8899143856786` and the `callbackPort` `3118`.